**Just checking before we plan the workflow: the LP reports from Valuation Reviewer still need people to approve them, right?**

Right. The README for the Valuation Reviewer managed-agent template in anthropics/financial-services carries a warning labeled "Not guaranteed," which reads: "LP reports require IR and CCO sign-off outside this agent." The template stages LP reporting, and its `publisher` tier produces `./out/lp-pack-<fund>.xlsx`, but the approval step is not something the agent performs. Both sign-offs, from IR and from the CCO, have to take place outside the agent, so your workflow needs its own step for them.